**`state_changes` mixes API and SDK entries**

`state_changes` holds what has changed since a driver's previous state report in the browser toolset, a beta feature of Anthropic's Python and TypeScript SDKs. Opened tabs, download events, refused navigations and dismissed native dialogs all go in it. Refusals and dismissals aren't API state changes, though. The SDK passes those two to Claude as text placed outside the `browser_state` block.